A Claude Tag Bundle is a named set of access to an organization's tools, used with Claude Tag, the feature where Claude works as a teammate in Slack. The Claude Tag API (beta, Claude Enterprise only) attaches a Bundle to a Slack channel or to a Slack workspace. It can also change the Bundle's instructions, GitHub repositories, loaded plugins, service credentials, and allowed or blocked domains.